**Q: I'm reviewing the Productive connector for Claude. How many tools does it have in total, and what's there besides the resource and report ones?**

Productive's listing on the Claude marketplace names 17 tools in all. Seven are resource tools, such as `create_resource` and `query_resources`, and two are report tools, `describe_report` and `query_report`. The remaining eight are:

- `get_current_person_and_organization`
- `load_skills`
- `perform_action`
- `productive_domain`
- `read_file_from_url`
- `search_organization_data`
- `search_project_data`
- `search_records`

Three of those eight begin with `search_`, and together with the resource tool `search_resource` they bring the connector's search-named tools to four.